**What should I write in the description of a custom tool that'll run under the `auto` policy in Claude Managed Agents? I was going to put "Calendar helper."**

Write what the tool changes. The `auto` value of `permission_policy` relies on the tool's name and description, and "Calendar helper" doesn't reveal whether the tool reads events, moves them or cancels them. State the effect directly, and give the tool a name that matches it:

```json
{
  "type": "custom",
  "name": "reschedule_meeting",
  "description": "Move a meeting to a new time, overwriting its current time, and notify every attendee.",
  "input_schema": {
    "type": "object",
    "properties": {
      "meeting_id": { "type": "string", "description": "Meeting to move" },
      "new_time": { "type": "string", "description": "New start time" }
    },
    "required": ["meeting_id", "new_time"]
  },
  "permission_policy": { "type": "auto" }
}
```